**Choosing a value for `setting_sources` (Claude Agent SDK, Python)**

An agent built with the Claude Agent SDK can read settings from three places, called setting sources, which you select in `ClaudeAgentOptions`:

| Source | File | Character |
|---|---|---|
| `"project"` | `.claude/settings.json` | version-controlled, shared by the team |
| `"local"` | `.claude/settings.local.json` | gitignored, for local settings such as hooks |
| `"user"` | `~/.claude/settings.json` | global settings for the user |

**If users will send custom slash commands,** include `"project"`. Slash commands are prompt templates kept in `.claude/commands/`, and once `setting_sources` is set they load only when `"project"` is in the list. The command itself travels as an ordinary query:

```python
async with ClaudeSDKClient(
    options=ClaudeAgentOptions(
        model="claude-opus-5-5",
        cwd="chief_of_staff_agent",
        setting_sources=["project"],
    )
) as agent:
    await agent.query("/slash-command-test this is a test")
```

**If the agent depends on hooks configured in `.claude/settings.local.json`,** pass `setting_sources=["project", "local"]`. Hooks are scripts that run automatically on events such as tool calls, and a list that lacks `"local"` does not load the hooks in that file.

**If the agent should run in isolation,** pass an empty list, `setting_sources=[]`.

**If you want the behavior of interactive Claude Code,** leaving the option unset gives it: since claude-agent-sdk 0.2, an unset `setting_sources` loads every source, including your personal `~/.claude` settings. An omitted option and an empty list therefore have opposite effects on those versions. The recommended practice in SDK code is to write the value out, so that you control what gets loaded.